**Top-level objects in Notion and the API**

Creating an object at the top level of a Notion workspace is not possible through the Notion API, according to the notion-api skill in Anthropic's claude-tag-plugins repository. A top-level object still has a `parent`, the field that records where it sits, but that parent type is read-only and cannot be used in a create request. The type is named `workspace` and appears as:

```json
{"type": "workspace", "workspace": true}
```